**Comparison: cost and model choice in Runs 2 and 3 of the Claude Code Migration Kit**

Both Run 2 and Run 3 of Anthropic's Claude Code Migration Kit took place on 2026-06-11 and ported the C library tinyexpr to Rust. The kit's RUN-NOTES.md lets the two be compared on how spending was recorded and how models were picked. A gate, in this kit, is a checkpoint in the process, some of which call for a human decision.

| Question | Run 2 | Run 3 |
|---|---|---|
| Could cost be known afterward? | No, it was unreconstructable | Yes, from session receipts |
| State of the cost log | Fix: every gate appends to `migration/cost-log.tsv` | Rows came out malformed; prompts now show a literal example row |
| How were models chosen? | Silent default for every agent | Untriggered default again; all subagents on the mid-tier model |

Run 3's session receipts give two sets of figures. Step 3 used about 2.04M subagent tokens across 35 agents in about 21 minutes. The Step 4 fixers used about 0.51M tokens across 12 agents in about 3.5 minutes.

The cost-log fix took two rounds: Run 2 showed that a log was needed, and Run 3 showed that its rows came out malformed, which led to the literal example row in the prompts. On models, Run 2's finding led the kit to have its feasibility step produce a Model plan that a human must decide on explicitly at a gate. Run 3 then fell back to a default for the second consecutive run, and the notes cite that repeat as exactly why the Model plan gate now exists.